# Glossary: names you meet in the self-hosted Claude Managed Agents Compose stack

These terms apply to the Docker Compose development stack of self-hosted Claude Managed Agents.

**`ant beta:sessions connect`**: The `ant` CLI command for chatting with a session. It works only in an interactive terminal.

**`ant beta:sessions:events send` and `ant beta:sessions:events list`**: The pair that replaces `connect` when no interactive terminal exists. The first delivers a message, and the second reads the reply.

**`ANTHROPIC_API_KEY` (in `.env`)**: The Claude API key with which the server makes model calls. The `.env` file holds the stack's secrets.

**`CMA_PG_USER` and `CMA_PG_PASSWORD`**: The database role's name and the database password. Leaving out `CMA_PG_USER` prevents the stack from starting.

**`CMA_SERVER__API_KEY`**: The server API key, which applications send with their requests to the server.

**`CMA_STORE__CREDENTIALS_ENCRYPTION_KEY`**: The key used to encrypt secrets that the server stores.

**`COMPOSE_FILE`**: A variable needed once you try the console on your server. From that step onward, every `docker compose` command needs the value `docker-compose.yml:docker-compose.oidc.yml`. In a shell that forgets variables between commands, write `COMPOSE_FILE=docker-compose.yml:docker-compose.oidc.yml` in front of each one.

**`readyz`**: The server's readiness check, queried like this:

```bash
curl -s http://127.0.0.1:8400/cma-server/readyz
```

**`ready`, `degraded`, `not_ready`**: The values of `status` in that answer. `"status":"ready"` means the server is ready. `"status":"degraded"` may show for a few seconds just after start, during the first checks, and becomes a problem if it persists. `"status":"not_ready"` calls for troubleshooting.